Lena writes prompts for an agent that plans warehouse layouts. In her old setup, the agent filled in a "question for the expert" field whenever it escalated, and she spent hours coaching it to summarise the background well. Moving to Claude Managed Agents, she went looking for the equivalent field and found none.

There is none to fill in. Under the `managed-agents-2026-04-01` beta header, an advisor is a more capable model declared in the `multiagent` roster as `{"type": "advisor", "model": ...}`. At runtime the platform surfaces that entry to the working model's primary thread as a tool named `advisor`, and the tool takes no input. The advisor reads the whole conversation up to the call instead of a query that the working model writes. Lena can drop her instructions on phrasing questions and packing context. What her system prompt still controls is when the working model reaches for the tool.